A data engineering lead named Owen set his team's review requirement to one person, expecting a second pair of eyes on every pipeline change. Then an analyst merged her own pull request with nobody else involved.

Owen's repository uses Claude Approvals, the GitHub pull request check in public beta for Team and Enterprise plans as part of Claude Ship. In its policy file, `.claude/approvals.yml`, the `seats` field sets how many people a rule asks for. With `seats: 1`, the author can meet the requirement alone, which is what happened here. With `seats: 0`, a pull request can merge without any human review, whether a person or a bot wrote it.

To require approval from a person other than the authors, Owen needs to add a policy rule that excludes authors.